**Q: I was thinking of being clever: start my Claude agent with a modest task budget, then bump it up partway through if the job turns out to be hard. Any downside to adjusting it on the fly?**

There is one: changing a task budget in the middle of a task invalidates the prompt cache. The task budget is the token allowance that all requests in an agent loop share and that the model sees counting down. After a mid-task change, input that was being read from the cache has to be processed uncached, and every uncached input token adds to the time to first token.

Choose the budget before the task starts, set it above what healthy tasks need, and leave it fixed until the task ends.